**Set up**, found at **Organization settings > Claude Science**, walks an admin through turning on Claude Science (beta) in Claude once it's available for the organization. An admin has to run it even if the standalone Claude Science app was already turned on, since the app's status doesn't enable the version in Claude. The network access option in **Set up** applies to the entire organization and usually starts on.